**Q: What do I get back at the end of `/one-pager`? A PowerPoint plus a picture of it, I think?**

Both of those, and one more item. The final step of the `/one-pager` command, in the Investment Banking plugin of Anthropic's anthropics/financial-services repository, delivers three things. The first is the one-pager itself, the single-slide company strip profile, as a PowerPoint (.pptx) file. The second is an image preview meant for quick review. The third is a summary of the key data points included on the slide. Delivery is the fifth step of the workflow and follows the visual review.